# Tutorial: a first Python request to Claude Opus 5.6

This exercise sends one Messages API call to `claude-opus-5-6` with Anthropic's Python SDK and prints the answer.

```python
client = anthropic.Anthropic()

response = client.messages.create(
    model="claude-opus-5-6",
    max_tokens=4096,
    messages=[
        {
            "role": "user",
            "content": "Compare a message queue with direct HTTP calls between two services",
        }
    ],
    output_config={"effort": "medium"},
)

for block in response.content:
    if block.type == "text":
        print(block.text)
```

**Step 1: notice what the request leaves out.** It has no `temperature`, `top_p` or `top_k`, because Claude Opus 5.6 requests must omit these sampling parameters. The `messages` list also ends on the user's turn. Ending it with a prefilled assistant turn, meaning a partly written reply for the model to continue, breaks the model's rules. Either mistake can return a 400 error.

**Step 2: leave thinking alone.** No `thinking` field appears, yet the model still uses adaptive thinking, which is always on for Claude Opus 5.6. The one alternative is to send the field with its type set to `"adaptive"`. Other thinking settings can return a 400 error.

**Step 3: pick an effort level.** The `effort` value inside `output_config` controls how much the model thinks. The example uses `medium`, which is the default. Try `low` for less thinking, and experiment with `high`, `xhigh` and `max`.

**Step 4: read the response by type.** The loop checks `block.type` before it prints anything. Claude Opus 5.6 can place `thinking` blocks at the start of `response.content`, so the first element is not guaranteed to be the text answer.